**`completed` and `failed` apply to any tool that the application runs**

The `status` values `completed` (the call has ended) and `failed` (it ended with an error) are available beyond async calls in the Claude API. The first `tool_result` of any tool that the application runs can carry either one, custom tool or not. Such a call doesn't require the wait tool (`wait_20261101`) in `tools`. A bash tool call illustrates the difference: it can't be async and can't be answered as running, yet its first result may say `"status": "completed"` or `"status": "failed"`.